**Revoking a connector without locking anyone out**

If an integration runs under an employee's own login, shutting it off can also shut that employee out. For this reason Claude for Manufacturing, an Anthropic plugin, requires each custom connector to use a dedicated integration user. Three further limits sit beside that one: passwords are never used, only tokens and OAuth; the permissions granted are the smallest set that meets the need; and writes are excluded except where one is truly required and approved. These rules make up Step 6, "Handle credentials properly," in the plugin's `custom-connector` skill.